**Q: I thought a Claude Design project's sharing settings controlled everyone who can see its files. What does `DesignProjectArtifactPublished` in the Compliance API feed mean, then?**

It marks a route outside those settings. In `GET /v1/compliance/activities`, a `DesignProjectArtifactPublished` object, with type `design_project_artifact_published`, records that a Claude Design project's content was published as a claude.ai artifact. Publishing makes a snapshot of one of the project's files viewable outside the project's sharing settings.

That does not make it public automatically. By default, a newly published artifact is visible only to the person who published it. The optional, nullable `is_public` field is true when anyone with the link can view the artifact and false otherwise. `design_project_id` identifies the project, for example "design_proj_01HX...".